**I installed Claude Desktop on an agency laptop and it went to claude.ai. Did I download the wrong app for Claude for Government?**

What you saw is the default behavior: a fresh install of Claude Desktop connects to claude.ai. To point it at Claude for Government, each device needs a setting called the bootstrap address (`bootstrapUrl`), which tells the app where to reach Claude for Government. Its value is your Claude for Government host plus a fixed path:

```text
https://<claude-for-government-host>/gateway-api/user/bootstrap
```

On managed devices, the address arrives in a configuration profile, and that profile also hides the claude.ai sign-in option. If an administrator instead enters the address by hand in the app's built-in configuration window, the user can still sign in to claude.ai on that device.